# Doctolib and the shifting bottleneck in software delivery

Doctolib is a large European healthcare company that has been active since 2013. Anthropic's Claude Code case study of the company puts its reach at 580,000 health professionals and 90 million patients. Practitioners use the platform for electronic health records, diagnostic support, prescription management and AI-powered clinical solutions, along with tools for scheduling, teleconsultation and practice operations.

The company's first reason for adopting Claude Code was to relieve engineers of repeatable work: documentation, tests, pull request reviews and technical debt. Jean-Claude Kuo, Staff Product Manager at Doctolib, described the starting point this way: "Engineers were spending valuable time on repeatable tasks instead of solving complex healthcare challenges."

That rollout worked, and the constraint moved. With code being written faster, the difficult part became the work surrounding it, which meant reviewing each change with the care that healthcare software demands, examining it for privacy and security risk, and confirming its behavior after it shipped. The case study notes that cutting corners on those checks was never an option, and that running all of them by hand on every change was not realistic either. Staff Engineer Nicolas Klarman stated the aim: "Our goal is to implement comprehensive checks that humans cannot consistently perform due to time constraints."

One response was under construction when the case study was written. Doctolib was building a multi-agent risk assessment framework to take the place of a single review agent. In that design, agents cover privacy, security and other critical dimensions, and the framework decides how much attention a given change needs. Klarman said the approach lets the company collect concrete evidence of what works in practice while progressively strengthening the security and reliability of the entire system.